# Review Checklist for an `anthropic_federation_rule` Configuration

These questions suit a code review of the resource that binds an external OIDC identity to Anthropic in the Anthropic Terraform provider (public beta).

**Are all five required arguments present?** They are `issuer_id`, `match`, `name`, `oauth_scope` and `target`.

**Which optional arguments are set?** The candidates are `applies_to_all_workspaces`, `deletion_protection`, `description`, `token_lifetime_seconds` and `workspace_id`. The `description` is free text.

**How specific is the match?** The resource's example, a rule named `prod-deploy-pipeline` with placeholder IDs, offers a point of comparison. It grants `workspace:developer` to a service account in one `workspace_id` and pins four JWT claims:

```terraform
match = {
  claims = {
    event_name          = "push"
    ref                 = "refs/heads/main"
    repository_id       = "123456789"
    repository_owner_id = "987654321"
  }
}
```

**How far does the rule reach?** With `applies_to_all_workspaces = true`, it covers every workspace in the organization, and workspaces created afterward are included.

**Does anything treat `workspace_ids` as the rule's full reach?** That read-only list of enabled workspaces can mislead in two cases. Under `applies_to_all_workspaces` it is ignored at exchange time even when it has entries. For older rules with only the legacy `workspace_id` binding, it may be empty.

**Are read-only attributes being assigned?** Besides `workspace_ids`, these are `id`, `issuer_name` (the issuer's display name at read time), `created_at`, `updated_at`, `archived_at` and three actor IDs tagged `user_` or `svac_`: `created_by_actor_id`, `updated_by_actor_id` and `archived_by_actor_id`.

**Is the rule still live?** A set `archived_at` marks it as archived, and an archived rule rejects token exchange.